`callZoomAPI(url, options, maxRetries = 5)` is the JavaScript example of exponential backoff with jitter in the rate limiting guide of the Zoom plugin for Claude, which calls this the simplest retry strategy for Zoom 429 responses. For a per-second limit, it waits a base delay that doubles with each attempt, plus jitter, a random addition of up to 20% of that delay:

```javascript
const baseDelay = Math.pow(2, attempt) * 1000;
const jitter = baseDelay * 0.2 * Math.random();
const delay = baseDelay + jitter;
```

After the last attempt, the function throws "Max retries exceeded for Zoom API".